**Answering several client tool calls before the reminder**

When an executor's response holds three `tool_use` blocks, the application owes three answers, each a `tool_result` whose `tool_use_id` equals the matching block's `id`. In a Python loop using Claude's advisor tool (beta header `advisor-tool-2026-03-01`), those answers go back together in a single user message, and any reminder to consult the advisor comes next.

```python
results = [
    {
        "type": "tool_result",
        "tool_use_id": block.id,
        "content": "Replace with your tool output.",
    }
    for block in response.content
    if block.type == "tool_use"
]
if results:
    messages.append({"role": "user", "content": results})
```

Anthropic's nudge example wraps this dispatch step in a function named `run_your_tools`.